Session threads are where the agents of a Claude Managed Agents workflow run (beta) do their work. A workflow is a program that an agent writes to run many agents. Each of those agents gets its own session thread, which the server creates as the workflow needs it, and works on a prompt that the program wrote. The run's agents work with the same files, in the session's sandbox.